The event stream of a Claude Managed Agents session is delivered over SSE (server-sent events), and SSE has no replay. When the connection drops in the middle of a session, simply opening the stream again resumes delivery from the current moment. Every event the session emitted while the client was disconnected is missed, and no error signals the gap.